Dana, a freelance bookkeeper on the Pro plan, spent ten minutes hunting through Claude's settings for a switch that would let her pick between her laptop and Anthropic's servers for a spreadsheet cleanup. She never found one, because it doesn't exist on her plan.

Her message box shows no separate Chat and Cowork options, which means chat and Cowork are combined for her account. In that setup, a Cowork task started in a conversation runs in the cloud, whether she begins it in Claude Desktop, in a browser, or on her phone. Pro, Max, and Ultra plans offer no setting for choosing where a task runs.

Dana can simply describe the cleanup in any conversation. If she wants new work to run only on her computer, the tool for that is Claude Code in the desktop app.